Priya maintains the booking site for a chain of climbing gyms. Her manager asks two things: can the team tell when a customer's Claude assistant is making a reservation through a browser that Anthropic hosts, and can the gym decide whether to permit it?

Both answers are yes. This traffic is called agentic browser use: some Claude products, including Claude Duet, drive an Anthropic-hosted browser to finish tasks a user assigns. Website owners have two signals for recognizing it:

1. The User-Agent header includes the token `Claude-Agent`.
2. The source IP address appears under Claude-Agent in the list at https://claude.com/.well-known/sail.

Priya should use both together, because anyone can send the same header. The addresses may change over time, so Anthropic recommends refreshing rules from that file automatically. Once the traffic is identified, the gym can choose to allow or disallow it.